Before a Cloud Run, Cloud Functions, App Engine, Compute Engine or GKE workload can reach the Claude API with its Google identity token, the Anthropic organization needs three resources: a federation issuer, a service account and a federation rule. Together they make up a Workload Identity Federation setup. One route is to send their values to the Admin API. The guided route is in the Claude Console: on the Workload identity page (`platform.claude.com/keys/workload-identity`), choose **Connect workload** and then the **Google Cloud** tile, and the wizard builds all three.